To give users a status line for each step of a Claude agent while the reasoning stays hidden, a Messages API request needs two things. One is the required beta header `thinking-display-updates-2026-08-18`. The other is the value `"updates"` in the `display` field of `thinking`. Together they show progress updates, a beta feature on select models such as Claude Fable 5.2 and Claude Opus 5.6.